**Q: I'm building a lead agent in Claude Managed Agents that hands work to other agents. I assumed the helpers go in `tools`, like any other capability. What tool type do I use?**

There isn't one, because the helpers are not a `tools[]` entry. The list of agents a coordinator can delegate to, called its roster, lives in `multiagent`, a top-level field on `agents.create()` and `agents.update()`. Set its type to `multiagent_20261001` and put up to 20 entries in `subagents.predefined_agents`. In the Python SDK, a fragment passed to `client.beta.agents.create()` looks like this:

```python
multiagent={
    "type": "multiagent_20261001",
    "subagents": {"type": "enabled", "predefined_agents": [reviewer.id]},
},
```

This is a beta feature, and the SDK sends the `managed-agents-2026-04-01` header for you. Amazon Bedrock accepts only the older `coordinator` type.